The entry's `scope` field determines whether the write tools of the local Microsoft 365 connector work in Claude Desktop on 3P. If the write scope that matches a tool isn't listed there, write tools are missing or fail. Fixing this takes two changes: add the write scope to the connector's managed configuration entry, and consent that scope on the Microsoft Entra app registration that the connector uses.